**Does Pendo put all its agent tasks on the most capable model, even though that means spending more on tokens?**

It did at the time of Anthropic's customer Q&A with Pendo. Zain Lakhani, Pendo's Chief AI Officer, said then that all of the company's tasks used the most capable model and that Pendo was "OK with burning token spend in exchange for intelligence." His summary was: "Whatever is the smartest, all the time. We'll figure out optimization later." He was speaking about the agent work behind Novus, Pendo's product for detecting and fixing usability issues, which runs on Claude Managed Agents.